**`toolErrors`, `errors` and `errorRate` in the MCP Inspector**

`toolErrors`, a field in the MCP Inspector load-test summary, counts results that came back carrying `isError: true`, which means the tool ran and reported a failure. `errors` counts calls that produced no result at all, for example because of a protocol error, a request timeout or a dropped connection. `errorRate` adds the two counts, divides by `requests`, and rounds to four places. In the excerpt below, 23 failures out of 41,210 requests give `0.0006`.

```json
{
  "requests": 41210,
  "toolErrors": 0,
  "errors": 23,
  "errorRate": 0.0006
}
```